To add a workspace with the Zoom Rooms API, send `POST /workspaces` (`createWorkspace`); to list workspaces, send `GET /workspaces` (`listWorkspaces`). Working on one workspace means using `/workspaces/{workspaceId}`, where GET fetches it (`getWorkspace`), PATCH modifies it (`updateWorkspace`) and DELETE removes it (`deleteWorkspace`). Its QR code is fetched with `GET /workspaces/{workspaceId}/qr_code` (`getWorkspaceQRCode`). These operations sit in the Workspaces tag of `rooms.md`, part of the partner-built Zoom plugin in anthropics/knowledge-work-plugins.